**Adaptive thinking and its two steering inputs**

Adaptive thinking is the mode in which Claude itself determines when to think and how much. A developer steers it in two ways: with the `effort` parameter and with prompting. Higher effort makes thinking more frequent and longer, while lower effort lets Claude skip it for simpler problems. Where adaptive thinking is available in the Claude API, effort is the recommended way to control thinking depth. Claude Sonnet 5.5 uses adaptive thinking by default.